**Chaining: extra work and its payoff**

Chaining, the practice of breaking a task into focused, sequential requests to Claude, might seem like extra work compared with writing one prompt. It often produces better results than cramming everything into a single prompt, though. The key for a developer using the Claude API is recognizing when a task is complex enough to benefit from being broken down into such steps.